**Q: Experienced `ant` user here. Which of my usual options and commands stop working once the CLI targets Claude Models on Google Cloud (Anthropic managed)?**

Two to know about right away. The general URL overrides, `--base-url` and `ANTHROPIC_BASE_URL`, aren't used on this platform, so setting them changes nothing. And `ant beta:worker` isn't supported here: self-hosted Managed Agents workers are something you write yourself on this platform.

If you really need a different URL, the platform has its own pair, `--google-cloud-base-url` and `ANTHROPIC_GOOGLE_CLOUD_BASE_URL`. The URL you put there receives the Google token, so unset any leftover value. Also note that `ant auth login` doesn't apply. Sign in with `gcloud auth application-default login`, on `ant` 1.43.0 or later.